**I write C# and every Managed Agents example I find says `mount_path`. What do I type, and what should I tell the PHP team?**

Type `MountPath`. The parameter sets where an uploaded file is placed in a Claude Managed Agents (beta) session sandbox, and its spelling depends on the SDK:

- Python: `mount_path`
- C# and Go: `MountPath`
- Java and PHP: `mountPath`

Your PHP colleagues therefore use `mountPath`, with a lowercase first letter. The array holding the file entry also changes case in C# and Go, where it's `Resources` and not `resources`. Under any spelling the parameter is optional, should start with `/`, and is rooted under `/mnt/session/uploads/`.